Each quarter an accounting firm's report generator gets a maintenance run, and the developer has been copying the assistant's instructions into a dated text file so he can recreate exactly the same helper next time.

Claude Managed Agents makes the file unnecessary. The agent returned by `client.Beta.Agents.New` in the Go SDK is reusable and versioned; an update that changes it creates a new version. He stores `agent.ID` and `agent.Version`, then hands both to each new session so it runs on that specific version:

```go
Agent: anthropic.BetaSessionNewParamsAgentUnion{
    OfBetaManagedAgentsAgent: &anthropic.BetaManagedAgentsAgentParams{
        ID:      agent.ID,
        Version: anthropic.Int(agent.Version),
    },
},
```

The version is wrapped in `anthropic.Int`, while the ID is passed directly. On Go SDK 2.16.0 and earlier, the union field is named `OfBetaManagedAgentsAgents`.